**Which account can redeem a Claude gift subscription**

A Claude gift subscription can be redeemed by any Claude account, regardless of which email address received the gift. The account used at the sign-in step does not have to match the address the sender chose. Other redemption rules still apply to that account, such as redeeming on the web and waiting for an active iOS App Store or Google Play Store subscription to end.